Near year end, a crypto tax adviser asks which of a client's purchases are furthest underwater and might be sold to offset gains. The TRES Finance report that holds this detail is Cost Basis Stack Per Wallet (COST_BASIS_STACK_PER_ACCOUNT), which lists lots. The tres-report-analyzer skill in the TRES Finance plugin for Claude Code gives Claude a checklist for its raw_data tab. Claude is to list the top 5 lots by unrealized loss, which the playbook treats as tax-loss harvesting candidates, and the top 5 lots by unrealized gain. The same checklist covers the total lot count, total cost basis and total unrealized gains, the oldest lots by Purchase Date, any lots with impairment along with the total impairment amount, and a breakdown by Cost Basis Method (FIFO, LIFO, etc.).